**Q: I tried `client.skills.list()` hoping to see skill activity across our organization, but that doesn't seem to be it. I'd also like the same for artifacts. What am I missing?**

`client.skills.list` calls GET /v1/skills and returns `SkillsPageCursor`, which is not the analytics endpoint. In the Anthropic TypeScript SDK, activity data lives in the beta organization analytics resource:

```ts
const skillActivity = await client.beta.organization.analytics.skills.list({ ...params });
const artifactActivity = await client.beta.organization.analytics.artifacts.list({ ...params });
```

The skills call goes to GET /v1/organizations/analytics/skills, and its result type is `BetaAnalyticsSkillActivitiesPageCursor`. The artifacts call goes to GET /v1/organizations/analytics/artifacts, and its result type is `BetaAnalyticsArtifactActivitiesPageCursor`.